# Choosing an Installation Method for Claude Code

Five ways to install Claude Code, Anthropic's agentic coding tool, are listed in the README of anthropics/claude-code. The choice depends first on the operating system, and one of the five is marked as deprecated.

**On macOS or Linux**, the method labelled as recommended is the install script:

```bash
curl -fsSL https://claude.ai/install.sh | bash
```

Those who prefer Homebrew on either macOS or Linux can install Claude Code as a cask:

```bash
brew install --cask claude-code
```

**On Windows**, the recommended method is a PowerShell command:

```powershell
irm https://claude.ai/install.ps1 | iex
```

WinGet is the other Windows option, and its package identifier is `Anthropic.ClaudeCode`:

```powershell
winget install Anthropic.ClaudeCode
```

**Through npm**, Claude Code is published as the package `@anthropic-ai/claude-code`, and a badge at the top of the README lists Node.js 18+. The command is still shown, but it carries the label "Deprecated":

```bash
npm install -g @anthropic-ai/claude-code
```

A note in the README states the position directly: "Installation via npm is deprecated. Use one of the recommended methods below."

The decision therefore comes down to a short rule. The `install.sh` script is the recommended route for macOS and Linux, and the `install.ps1` script is the recommended route for Windows. Homebrew and WinGet are listed alternatives for their respective platforms, without the "Recommended" label. A new installation should not go through npm. For further installation options, uninstall steps and troubleshooting, the README refers readers to the Claude Code setup documentation.